**Contact email** is the field of the Claude Platform on AWS **Request higher limits** form that determines where the answer goes. It holds one email address, and Anthropic support replies there after reviewing the request. Like every other field on the form, it must be filled in before you click **Send request**, although rough estimates are acceptable for the numeric fields. Check the entries before sending, because an organization is allowed one request every 24 hours.